# How to have the Claude API retry a declined request

Server-side fallback is a Claude API capability in which the API itself retries a request that a model has declined, using another model called the fallback model. The steps below turn on the mode in which the API also selects that model.

1. **Send the required header.** Include the `server-side-fallback-2026-07-01` header with the request, because the `"default"` mode needs it. Server-side fallback was a beta capability as of July 24, 2026.
2. **Set the parameter.** Give the `fallbacks` parameter the value `"default"`.
3. **Leave model selection and retries to the API.** In this mode you don't have to name fallback models or write your own retry logic, since the API picks the model after a refusal.
4. **Expect that some refusals will remain.** The mode does not retry every declined request.

## What happens after a refusal

The outcome depends on the refusal category, meaning the category under which the declined request falls.

| Refusal category | Result with `fallbacks` set to `"default"` |
|---|---|
| Anthropic recommends a fallback model for it | The API retries the request on that recommended model |
| Anthropic has no recommended fallback for it | The refusal stands |

An application that uses `"default"` can therefore still receive a refusal whenever the request lands in a category with no recommended fallback.